**Do two services on different SDK majors talk to the same API version?**

*We have an older worker and a newer web app, both calling Claude through the Anthropic C# SDK but on different major versions of the package. I assumed the server simply gives everyone its latest API version.*

That assumption doesn't hold. Each request to the Claude API uses an API version, and in the C# SDK it is determined by the installed `Anthropic` package: requests use whichever API version was current when that package's major version was released. The day you send the request isn't what decides it. Your worker and your web app can therefore be on different API versions. For example, 13.0.0 was the first release to use `2026-10-21`, so a service on an earlier major isn't using that version.